**Is a partnership needed to list a Claude plugin?**

Developers who want a plugin listed inside Claude do not begin with a partner application, because no such program stands ahead of submission. What does stand between submitting and being listed is a check: Anthropic looks at every submission before it appears. This review applies to Anthropic's directory, the catalog of plugins and connectors at claude.ai/directory.